One base URL and one request format serve every caller of Claude Platform on AWS, whichever credential the caller presents. An application can therefore move from one authentication method to the other and keep sending requests of the same shape to the same address. The first option, and the primary one, is to sign each request through AWS IAM using Signature Version 4, known as SigV4. The second option is to supply an API key.